`/v1/messages` with `diagnostics` is how an application uses cache diagnostics, the Claude Platform feature that compares consecutive requests to locate a prompt cache miss. A team with data-handling requirements has two statuses to note for it. Under HIPAA, it is not eligible. Under zero data retention (ZDR), it is eligible on a qualified basis, with restrictions that apply to Covered Models. Prompts and Claude's outputs are not stored, but a fingerprint made of cryptographic hashes and token-count estimates is held briefly so the API can compare it against the next request.